Owen is an Owner in an Enterprise organization and is connecting an older reporting service to a shared, Anthropic-hosted Claude Code cloud environment. The service doesn't take an API key in a request header, and the form in front of him seems built for exactly that.

He is adding a network secret, a credential stored outside the session's VM that Anthropic's agent proxy adds to requests. The form's **Secret type** defaults to **Bearer**, which is meant for header keys. For an API that authenticates another way, Owen picks a different **Secret type**.

The choices may look familiar. They are the same list that Claude Tag, the Slack integration for Team and Enterprise plans, offers for its connections. Members with the Admin or User role on those plans get a shorter form instead.